**Xcode installed, but no iOS simulators**

Having Xcode on a Mac doesn't guarantee having iOS simulators. If Xcode has none to list, Claude Code Desktop shows a set of setup steps and marks each one done as it finishes, so you can see what remains. This guided list appears in the iOS Simulator pane, a public beta feature on macOS, when the pane says that no simulators were found.